**Offering stable and early-access builds of one Claude Code plugin**

Suppose some users want tested builds of a plugin while others want the newest work. Claude Code supports this through a pair of marketplace catalogs, each listing the same plugin at a different ref, with users picking which catalog to add. The pair can't share a top-level `name` value: that field is how Claude Code tells marketplaces apart, and a duplicate name can't be registered alongside the first. This two-catalog setup is called running release channels.